`/drift-review` is an example of a custom skill made in Claude Cowork from a design system drift review. Once the review yields a report worth posting on a pull request, this prompt creates it:

```text
Make what we've done in this task so far into a skill called /drift-review.
```

The skill can include severity thresholds, allowed exceptions, component-to-code mapping and the comment tone engineers respond to. Review the skill afterward, and save it if Claude hasn't already.